**Finding last year's lease without leaving the conversation**

A paralegal at a property firm was working through a renewal with Claude and needed the original lease. The firm keeps its files in NetDocuments, and she wanted to pull the document up in the same place she was already working.

The NetDocuments plugin, listed in the Claude marketplace at claude.com/marketplace/plugins/netdocuments, addresses this case. Its listing carries the line "Securely access your documents in NetDocuments" and says that users can search and retrieve documents from their NetDocuments repository directly from Claude. A repository here means the organization's store of documents in NetDocuments.

To set it up, she opens the plugin's page and selects "Add to Claude", which opens in a new tab. According to the listing, she can then search her firm's repository for the lease and retrieve it from within Claude.